**Walkthrough: one worker's answer, from phone to business owner**

This walkthrough follows a single response through AIKKA, the voice survey tool built by the community lender Pacific Community Ventures (PCV), as Anthropic's case study describes it.

1. **The worker speaks.** After opting in, a respondent answers an open-ended question aloud on a smartphone, in their native language. The case study points out that an anonymous survey draws out remarks workers would never make to their boss.

2. **The answer is transcribed and tagged.** An engine turns the speech into text. Claude, which AIKKA runs as Claude Opus through the API, labels the text for sentiment, emotion and theme, and a dashboard updates as answers arrive. Sachi Shenoy, PCV's Chief Data Officer, gave an example of the kind of label Claude produced for a mixed answer, which began "tepid positivity mixed with uncertainty."

3. **PCV's staff interpret the results.** CEO and President Bulbul Gupta credited the model with speed: "Claude has brought the analysis time down massively." In the same comment she said that monitoring, evaluating and assessing the insights remains the team's job, along with communicating the "so what" to external stakeholders.

4. **Names come off.** PCV removes the names before it packages the responses for employers.

5. **The owner receives the feedback.** The candid answer from step 1 reaches small business owners as part of anonymized feedback on retention and satisfaction. Shenoy reported on how owners have taken it: "Being able to share that feedback back with business owners has been game-changing for them."